"Will I have to give Claude access again every time I start something new?" asks Hana, an account executive who works in Salesforce, Slack and Microsoft 365 all day. She has put off linking them to Claude Cowork because she expects a setup chore before each task.

The setup happens only once per tool. In Claude Cowork, a connector is the link that lets Claude read from and write back to a system. Hana adds a connector for each tool she wants Claude to use, which in her case means three: one for Salesforce, one for Slack and one for Microsoft 365. She authorizes each of them once. From then on, Claude can use that tool in any conversation, so a task she starts next week can already reach all three.